**Q: I'm new to this codebase, and our Skills code calls `displayTitle()`, `latestVersion()` and `hasMore()`. None of them compile on the newer Anthropic Java SDK. What should they be?**

All three were affected by version 2.59.0 (2026-08-27), which moved the beta Skills service (`client.beta().skills()`) to the generally available shapes.

- `displayTitle()` became `displayName()`, both on the Skill object `BetaSkill` and on `SkillCreateParams`.
- `latestVersion()` became `latestVersionId()` on `BetaSkill`.
- `hasMore()` was dropped from `SkillListPageResponse` and `VersionListPageResponse`.

The first two are accessor swaps, and the `SkillCreateParams` one touches the code that creates Skills as well as the code that reads them. The third is a removal, so any loop that tested `hasMore()` on those two response classes needs reworking.